A developer joining a conference-tech team wants to know how much of the ticketing and recorded-video side of Zoom Events can be driven by code before she plans her sprint. The Zoom plugin, a partner-built Claude plugin in Anthropic's knowledge-work-plugins GitHub repository, has an inventory for this in `skills/rest-api/references/events.md`, its Zoom Events API reference. That file groups operations by tag and lists five under Tickets, nine under Video On-Demand, four under Video On-Demand Registrations and two under Videos. Every path is relative to one base URL:

```
https://api.zoom.us/v2
```

The file mirrors the official Zoom API Hub OpenAPI document and is meant for endpoint discovery. Scope names are defined per operation, so she should check the API Hub operation page for the exact scopes before implementing any call.